**Flattened CSV output in instrument-data-to-allotrope**

Flattened CSV is the two-dimensional tabular output of `instrument-data-to-allotrope`, a skill in Anthropic's bio-research plugin. Each measurement becomes one row, and the metadata is repeated across rows. The skill names it as the best choice for quick analysis, for Excel users and for systems without JSON support. Generating both the CSV and Allotrope Simple Model (ASM) JSON is also an option, which the skill offers for maximum flexibility.